A meeting-notes tool turned off automatic retries so that it could switch quickly to normal speed when throttled. Since then, occasional server hiccups that users never used to see have been showing up as failed summaries.

The cause is the scope of the setting. For a fast mode fallback, where a `speed="fast"` request to a model such as Claude Opus 5.5 is retried at standard speed after a rate limit error, the Anthropic Python SDK's `max_retries` is set to `0`. That value disables more than `429` retries: it also stops retries for other transient errors, such as overloaded and internal server errors. The calling code has to resend after those itself. In Python, that means catching `anthropic.APIStatusError` and `anthropic.APIConnectionError`, re-raising status errors whose `status_code` is below 500, and resending the rest for a limited number of attempts.